The Primary Owner at a behavioral health provider enabled HIPAA in Claude Enterprise and accepted Anthropic's Business Associate Agreement (BAA). Staff can still open Claude Code and Cowork, so a team lead concludes that both are ready for protected health information (PHI).

Access proves nothing about coverage here. The HIPAA configuration is a separate organization setting that brings Claude Code (local mode) and Cowork (local mode) under the BAA. In an organization that has enabled HIPAA but hasn't applied it, members can still use Claude Code and Cowork where an Owner has them turned on. In that state Cowork is not covered, and neither is Claude Code without zero data retention (ZDR). Claude Code in the terminal and the Code tab of Claude Desktop is covered through ZDR for Claude Code, available for qualified accounts only. The Primary Owner must apply the HIPAA configuration to cover both products in local mode.